Daily horoscopes for an astrology app stop arriving the morning after its developer switches from Claude Haiku 4.5 to Claude Haiku 5.5. Every call fails with a 400. The old request did three things: it typed the first words of the model's reply ("Today, the stars"), capped the model's thinking at a fixed token count, and turned up a setting for more varied wording.

Each of these returns a 400 on Claude Haiku 5.5:

- assistant prefill, meaning a request that supplies the start of the assistant's reply
- `budget_tokens`, the manual thinking allowance
- non-default sampling parameters

All three have to come out of the request. Resetting a sampling parameter to its default is not enough on API version `2026-10-21`, where Claude Haiku 5.5 rejects any value, so the field itself must be deleted. The desired opening words can be asked for in the prompt.